An infrastructure engineer at a logistics company runs a shipment-tracking chatbot on Claude Platform. She likes three habits her team has with its other systems: changing keys on its own schedule, checking when a key was used, and cutting off a vendor's use of a key without filing a request. She asks whether data stored by Claude can work the same way.

It can, with customer-managed encryption keys (CMEK). The company creates the key in its own AWS KMS, Google Cloud KMS, or Azure Key Vault, and Anthropic uses it to encrypt certain data at rest. Because control of the key remains with the customer, her team can rotate it, audit its use, and remove Anthropic's access. Removing access has consequences: within about an hour of the key being disabled, Anthropic can no longer decrypt the data it protects.